Drafting a blog post, a social media update, an email newsletter, a landing page, a press release or a case study calls for a different structure each time. Anthropic's marketing plugin collects templates and writing guidelines for all six of these formats in one skill, named `content-creation`. It lives at marketing/skills/content-creation/SKILL.md in the anthropics/knowledge-work-plugins repository on GitHub.